A release engineer named Tomasz inherits a Windows meeting app and finds three folders from Zoom's kit in the project. He is writing the installer and wonders whether customers need all three.

They need only one. The deployment guide in the Zoom plugin, a partner-built plugin in Anthropic's knowledge-work-plugins repository, separates development from release for the Zoom Meeting SDK on Windows. Development draws on three folders: `\lib` holds the link libraries, `\h` holds the header files, and `\bin` holds the runtime DLLs (the libraries that the app loads when it runs). Deployment or release requires only `\bin`, and its runtime DLLs are copied to the app's directory.

So Tomasz keeps `\lib`, `\h` and `\bin` on the build machine and, of the SDK's own files, packages just the `\bin` DLLs. The Microsoft Visual C++ runtime libraries are a separate requirement that he also has to cover.